**Telling a Managed Agents grant apart from other JWT bearer assertions**

A token endpoint that accepts JWT bearer requests may receive more than one token format; Claude Tag's tokens, for example, are formatted differently. A workload authorization grant from Claude Managed Agents (beta) shows its nature in two spots. Among the claims, `platform` equals `managed_agents`. In the header, which in the documented example also has `alg` `ES256` and a `kid` shaped like `key-...`, the value `oauth-wag+jwt` appears under `typ`.